Vertex AI, Google Cloud's managed platform for Claude, limits fast mode to Claude Fable 5.2 and Claude Mythos 5.2. Claude Opus 5.6 joins them only if the Fast Mode docs page lists it for Vertex AI. That condition is not specific to Google Cloud: on any platform, Claude Opus 5.6 has no fast mode unless the page lists it. Claude Opus 5.5 and Claude Opus 5 have no fast mode on Vertex AI.